Custom audio enters a Zoom Video SDK for Linux session through a sender object's `Send` method, guarded by a null check:

```cpp
if (audio_sender_) {
    audio_sender_->Send(data, len, sampleRate);
}
```

That `audio_sender_` pointer is saved in `onMicInitialize(IZoomVideoSDKAudioSender* sender)` and reset to `nullptr` in `onMicUninitialized()`. Two more callbacks, `onMicStartSend()` and `onMicStopSend()`, complete the set. All four are overridden by a class implementing `IZoomVideoSDKVirtualAudioMic`, as shown in the Linux guide of the Zoom plugin in anthropics/knowledge-work-plugins.